**Troubleshooting: Claude for iOS shows no health data, or only part of it**

*Symptom.* You ask the Claude iOS app something like "Show me my sleep patterns over the past two weeks," and the Apple Health data is absent or incomplete.

*Background.* Claude reads activity, workout, vital sign, body measurement, sleep and nutrition data only when your question calls for it and you have granted permission. It requests access to particular categories as it needs them, through the standard iOS Health permissions screen, where you select each data type to share. A type you left unselected is therefore a likely cause.

*Checks*

1. **Plan and location.** Health features are in beta. Confirm that you are on a Pro, Max or Ultra plan and are located in the US.
2. **Shared data types.** Open Settings > Health > Data Access & Devices > Claude and confirm that the relevant types are granted. You can modify them there whenever you like.
3. **Recording.** Make sure the data is actually being recorded. Some data types require an Apple Watch or a compatible device.
4. **History.** If you started tracking a metric recently, there may be too little historical data for trend analysis.
5. **One type at a time.** Ask about a single data type, such as step count or resting heart rate, to confirm which categories Claude can access.

*Limits.* Claude reads Apple Health entries but cannot write or modify them. It is not a medical device and cannot provide medical guidance; always consult a licensed professional.